**How a symlinked write could escape a worktree in older Claude Code**

On older versions of Claude Code, a write from a session isolated in a worktree could pass through a symlink and end up in the shared (main) checkout. The check at that time looked only at how paths were spelled and didn't follow symlinks to their real location. This applied to the worktree-isolation guard in versions before v2.1.217; the guard in that version and later resolves symlinks before checking.